Typing `:heart:` in the Claude Code prompt input began inserting ❤️ on July 21, 2026, and typing only `:hea` showed suggestions. Version 2.1.217 introduced this behavior as emoji shortcode autocomplete. Users who preferred not to have shortcodes completed into emoji could turn the feature off with the `emojiCompletionEnabled` setting.